**`environment_create_disabled` (HTTP 403)**

`environment_create_disabled` is an error code returned by the Claude API's beta Create Environment endpoint, `POST /v1/environments`. It arrives with HTTP status 403 as the value of `error.details.error_code` in the response body. The code means that Anthropic has turned off creating environments for the calling organization. The restriction applies to new environments only: environments that the organization already has still work.